**Two quick status checks on the Claude Messages API**

*Filling in an overview table of the APIs we use. For the Messages API: beta or stable? And what goes in the zero data retention column?*

For the first column, write stable. For the second, write eligible with a condition. Standard Messages API calls that generate Claude responses are eligible for zero data retention (ZDR), but restrictions apply to Covered Models, so a bare "yes" would overstate it. Check whether the model you call is a Covered Model before finalizing that cell.

The stable status describes the Messages API itself. Individual features can differ: message threads, which let the API keep a conversation between requests, are in beta.